Lot descriptions for an auction house are written by an agent. The session was created without complaint, but partway through an estate sale the stream reports a failed model request. The cause turns out to be a refusal of one of the session's tool options.

This can happen in Claude Managed Agents (beta, header `managed-agents-2026-04-01`) when a running session uses async tools: the Messages API refuses them for the thread's model or for your organization, and the stream carries a `model_request_failed_error` event. Other failed model requests share that type, so treat the refusal as one cause to check.

Recovery takes two steps:

1. Interrupt the agent so that its open scripts end.
2. Create a new session. Leave async tools out of it, or, if the model was the cause, pick a model that supports them.